`sandbox.credentials.preset` set to `"none"` keeps saved SSH and cloud logins readable to sandboxed commands in Claude Desktop Code sessions, where version 18.57950.2 and later can hide them. Set it in the Claude Code managed settings where the session runs, on the device or the SSH host, together with `parentSettingsBehavior` set to `"merge"`. The preset also opens Claude Code's own sign-in file, `~/.claude/.credentials.json`, and it opens nothing while `blockReadsOutsideWorkingDirectories` is on. The alternative, also with `"merge"`, is to list paths such as `~/.ssh` in `sandbox.filesystem.allowRead` in place of the preset.